Sofia leads a team whose laptops hold many sibling repositories. After an edit landed in the wrong project, she added `Edit(*)` to the Claude Code allow rules and treated it as a fence around the current one.

That rule is an unreliable fence. An allow rule lets a tool run without manual approval, and a file-tool rule such as `Edit(*)` is meant to pre-approve the tool only in the working directories. Claude Code versions before v2.1.317, however, treat it as the bare name `Edit`, which pre-approves paths outside those directories too. Later versions can behave the same way if Anthropic turns the working-directory limit off, so upgrading every laptop doesn't settle the matter. The right approach for Sofia is to block file-tool reads and writes outside the working directories instead of counting on a `(*)` allow rule.